The second organization, in the Claude Platform arrangement that keeps protected health information (PHI) out of Enterprise Frontier Safeguards (EFS), carries customer traffic that has no PHI. It has two required properties: it's set to **Customer use**, and it's separate from the company's internal organization. There are two ways to get it. If the Verification Portal offers an organization for customer use, create or link it in the portal. If the portal makes no such offer, ask your Anthropic account team.